An auditor of one small Claude API application may find a report whose volume is far beyond what the code could produce, or which names models the application does not use. Such a mismatch can arise because unfiltered figures span the whole organization, Claude Code and Console activity among them. The remedy has two parts: compare with a code-based estimate, then filter both Usage and Cost Analytics API endpoints by `products[]` and, where that separation exists, by `api_key_ids[]` or `workspace_ids[]`.